An analytics engineer for a locksmith-training app must answer two questions from response logs: where did the main model hand over, and did the backup end up answering? She has been using one field for both and her numbers look low.

Requests to Claude Fable 5.2 (`claude-fable-5-2`) that use the Claude API's beta `fallbacks` parameter return two distinct signals. `fallback` blocks in `response.content` are switch points, one for each model that ran and declined during this turn. A `fallback_message` entry in `response.usage.iterations` is the served-by signal. So-called sticky turns contain no `fallback` block at all, which means only `usage.iterations` reveals them.

```typescript
const switches = response.content.filter((block) => block.type === "fallback").length;
const fallbackRan = (response.usage.iterations ?? []).some(
  (entry) => entry.type === "fallback_message",
);
```

In this TypeScript, `switches` answers the first question. `fallbackRan` answers the second only when `response.stop_reason !== "refusal"`, because the fallback model can decline too.